Workflow patterns are repeatable recipes for implementing features with the Claude API, and they have worked well for other engineers. Evaluator-optimizer, in which a producer creates output and a grader evaluates it until it is accepted, is one of them. Identifying a pattern does nothing on its own, however. The developer still has to write the actual code that implements it.